A courier dispatch system lets Claude assign drivers through a strict tool call and shows the response live. Occasionally the progress indicator for an assignment never clears, because the code is waiting for a "this part is finished" signal that does not come.

Streamed strict tool calls in the Claude Messages API have two quirks. The `input` might arrive all at once at the end of the call, so a gradual trickle of `input_json_delta` fragments is not guaranteed. The `tool_use` block can also stay open, meaning that no `content_block_stop` event is sent for it. No other block follows an open block.

The dispatch code should keep reading events without depending on that block's stop event. The decision to act comes from `stop_reason` in the `message_delta` event: a driver is assigned only when the stop reason is `tool_use`.